A Claude Platform workspace whose data retention setting is locked may be in that condition because of its encryption key. The lock is applied when a customer-managed encryption key (CMEK), meaning a key kept in your own key management service, is attached to the workspace. A team planning both a retention choice and CMEK for one workspace should settle the retention choice first, since the key can't be removed afterward.